**Serving an agent's model requests from one geography**

Where compliance dictates the geography of model requests, depending on the workspace default is the wrong approach in Claude Managed Agents; the geography should be fixed on the agent itself. Two values exist, `"us"` and `"global"`, and an agent can use only one that the workspace lists in `allowed_inference_geos`. In Python, pass `model` to `client.beta.agents.create` as a dict instead of a plain string, and put the value under the key `inference_geo`.

```python
from anthropic import Anthropic

client = Anthropic()
agent = client.beta.agents.create(
    name="us-pinned agent",
    model={"id": "claude-sonnet-5-5", "inference_geo": "us"},
    system="You navigate GitHub repositories.",
)
```